# Worked example: one customer reply on Anthropic's business development team

This walk-through follows a single email through the process that John Albert, a business development rep at Anthropic, described and recommended in an article dated August 7, 2026. The scenario is illustrative, and the practices are his.

**A prospect writes in with a product question.** The team's inbox skill, a Claude workflow that runs every hour, scans the rep's inbox, finds the threads that need an answer and drafts a reply.

**The draft is written in the rep's voice.** Albert suggests that each rep can have Claude learn their writing style, with the aim that drafts sound like the sender when they arrive. In this example the rep has already done so, and the skill uses that style profile.

**The rep reviews it.** The reply waits as a draft. Albert advises keeping a person on every send, and he describes his own team's practice this way: "Claude can generate drafts, but we still read, edit, and send them." The rep reads the reply, finds a paragraph that misses the prospect's question and rewrites it.

**The correction is saved.** Fixing this one email is only part of the job. Albert's advice is that whenever a rep corrects a draft or dismisses a hook, they should have Claude record the reason in the skill. The purpose is to stop the same mistake from recurring, so the rep asks Claude to note why the paragraph was changed.

**The rep sends the email.** Claude supplied the draft, and the rep made the final edit and the send.